**Q: Am I right that mcp-auth-method-selection handles more than OAuth?**

That's correct. In the MCP Connections - Automations.app plugin, made by Automations.app and listed in the Claude marketplace, mcp-auth-method-selection covers OAuth along with custom header API keys, bearer tokens and truly public tools. Its job, as the listing puts it, is to choose or review a documented external MCP authentication mechanism, so it applies both when you are picking a method and when you are checking one. The description adds two limits: the mechanism in question is a documented one, and the work is done without exposing secrets.